**Incident write-up: a signed-in Windows developer whose code found no Claude API credential**

**Summary.** A developer on Windows signed in to the Claude API with the `ant` CLI, then ran the project from outside the environment that held the sign-in. The code did not find it.

**What happened**

1. The developer opened Windows Subsystem for Linux (WSL) and installed `ant` with the script that serves macOS, Linux, and WSL:

   ```bash
   curl -fsSL https://platform.claude.com/install/ant.sh | sh
   ```

   A teammate had suggested `brew install anthropics/tap/ant`, which is the Homebrew route for macOS.
2. Still in WSL, the developer ran `ant auth login`. The browser opened, and as this was a first sign-in by a member of two organizations, it asked for an organization and then a workspace. The CLI stored an access token for that workspace.
3. The developer started the project directly on Windows.

**Cause.** After a sign-in inside WSL, the code has to run inside WSL as well in order to find that sign-in.

**Fix.** The developer ran the project from WSL.

**Follow-up.** The project's cURL smoke tests also run in WSL now. cURL does not pick up the token by itself, so each request carries this option:

```bash
-H "Authorization: Bearer $(ant auth print-credentials --access-token)"
```

Every run of `ant auth print-credentials` renews an expired or nearly expired token before printing it. The team's runbook has one new line: when that command warns that it couldn't renew the token, run `ant auth login` again.